A result that falls below a confidence threshold is routed to a person for review: that rule applies to every digital worker (reusable automation) at MVB Bank, and each worker's threshold is set through testing. More broadly, whenever AI is involved at the bank, a human stays in the loop. MVB's AI team and its Information Security group established this governance ahead of the first build, Anthropic's case study reports.